# Worked example: messaging an agent during a deploy

The goal is to ask a release agent for a deploy and then request a release note before the deploy finishes. The code uses the Python SDK and a Claude Managed Agents (beta) session created with async tools turned on. It assumes `client`, `session_id` and a `deploy(call_id, tool_input)` function of your own that runs the tool and sends its result.

One helper sends every message, as a `user.message` event:

```python
def send_message(text: str) -> None:
    client.beta.sessions.events.send(
        session_id,
        events=[{"type": "user.message", "content": [{"type": "text", "text": text}]}],
    )
```

The main loop opens the event stream before it sends the first message:

```python
with client.beta.sessions.events.stream(session_id) as stream:
    send_message("Deploy main to staging.")
    for event in stream:
        match event.type:
            case "agent.custom_tool_use" if event.name == "deploy":
                threading.Thread(target=deploy, args=(event.id, event.input)).start()
                send_message("While that runs, draft the release note.")
            case "agent.message":
                for block in event.content:
                    if block.type == "text":
                        print(block.text)
            case "session.status_idle":
                if event.stop_reason.type != "requires_action":
                    print(f"Session idle: {event.stop_reason.type}")
                    break
            case "session.status_terminated":
                break
```

When the agent calls `deploy`, the event supplies the tool name, the call ID and the input. The thread takes over the slow work, which frees the loop to send the second message while the call is still running.

Anything the agent writes comes in `agent.message` events, and the loop prints the text blocks of each one. An idle status with `requires_action` does not end the loop, because the turn continues while a call waits on the client. Any other idle stop reason, or a terminated session, ends it.